**The "add duration to date time" tool**

"Add duration to date time" is a custom tool in the reminder project of the Claude Academy course "Claude with Google Cloud's Vertex AI". It handles the math of adding time periods to dates. For a question such as "what date is 379 days from January 13th, 1973," Claude hands the calculation to this reliable tool, which computes it accurately, so the result does not depend on Claude's own arithmetic.